A release manager noticed that Claude carried out an irreversible GitHub action during a task without asking her. She checked the managed configuration of Claude Desktop on 3P (third-party) and found no `"allow"` under that tool's exact name in `toolPolicy`, the per-tool approval setting on a `managedMcpServers` entry.

The explanation is her app version combined with the task's mode. Ordinarily, some irreversible actions of a built-in server need an exact-name `"allow"` before they run unprompted in tasks. In Claude Desktop 19.39161.1 or later, a task running in Auto mode doesn't need that entry for GitHub's irreversible actions: the safety classifier decides whether they go ahead, and the user sees no prompt. If she wants a person to confirm such a call, her administrator can set the tool to `"ask"`, which makes every call Claude makes to it need approval.